A customer-owned storage bucket that receives nothing but Transcripts and Safety Cases shouldn't be monitored through Claude Platform organization webhooks (beta). The picture differs for a bucket that a workspace uses for Sealed Safety Data, and for one that workspaces have stopped using, which has the `draining` status. Those two kinds fall under the check that Anthropic runs once a day, and its results start `external_storage.failed` and `external_storage.recovered`.